**When time heals an error and when it does not**

A failed call to the Claude API raises a practical question: would the identical request succeed if it were sent again a little later? For three status codes the answer is usually yes. They are 429 (`rate_limit_error`), 500 (`api_error`) and 529 (`overloaded_error`). The summary codes 400, 401, 402, 403, 404 and 413 are not retryable.

The Anthropic SDKs act on this without any extra code. When a response is a 429 or falls in the 5xx range, the SDK sends the request again using exponential backoff, a schedule in which each wait is longer than the one before. Unless the application changes it, the setting is `max_retries=2`.

An ordinary 429 also tells the caller how much patience is needed. Its `retry-after` response header holds a number of seconds to wait before the next attempt.

One 429 breaks the pattern. A usage tier has a monthly spend cap, and an organization that reaches it receives a 429 that short waits do not clear. Two signs identify it. The response has no `retry-after` header, and on the Messages API the field `error.details.error_code` contains `enforced_spend_limit_reached`. Every retry, whether it comes from the SDK or from application code, fails until access resumes.

The status code alone is therefore not enough to decide on a retry. A 500 or a 529 goes into a backoff schedule. A 429 needs a second look at its headers and, on the Messages API, at its error code, because that look separates a wait measured in seconds from a block that lasts until access resumes.